Manual adaptation of Claude for commerce, the open-source blueprint for shopping and merchant agents, is the alternative to its Claude Code plugin. It has three parts. Implement the shopping or merchant backend interface, through which the agent reaches your systems, over your services. Use the configuration flags to switch off systems you don't have. Then set your brand name, assistant name, and voice. The repository's backend guide covers identity and credentials, ordered flows, checkout hand-off, and products with options.